A chief of staff is drafting a proposal to roll out AI tools across sales, marketing and engineering. The leadership team will ask how many hours people at other companies say they save.

One data point comes from AirOps, a software startup that adopted Claude Enterprise and Claude Code across its organization. When AirOps polled its team about Claude's impact, the consensus was a 2x increase in productivity, and individual savings ranged from 20 to 40 hours per week. Some answers were specific. One team member reported finishing two weeks of work in one week. Another described spending 15 to 20 hours per week in Claude Enterprise alone, plus 40 hours weekly in Claude Code. These figures, published in Anthropic's case study of AirOps, are employees' own reports from an internal poll, and the proposal should present them that way.